Send a Claude API request with no effort setting to Claude Opus 5.6, Claude Sonnet 5.6 or Claude Haiku 5.5, and it runs at `medium`. Send one to Claude Opus 4.8 or Claude Fable 5.2, and it runs at `high`. The value applied in each case is the model's default effort. When a Claude model's listing shows no such value, effort cannot be set for it, because the parameter is unsupported there.